**Falling back from server-managed to endpoint-managed settings in Claude Code**

Clearing Claude Code server-managed settings in order to fall back to endpoint-managed settings, the kind deployed to devices through MDM, registry policies or managed settings files, doesn't take effect everywhere at once. Cached settings stay on each machine until its next successful fetch. Keys that apply only at startup, such as `model`, remain in effect until developers restart Claude Code. To see which managed source is active, run this in a session:

```
/status
```